**The type for `applyFlagSettings()` doesn't include `effortLevel: "ultracode"`. How do I turn that on from TypeScript?**

In the TypeScript Agent SDK, `effortLevel: "ultracode"` requests `xhigh` effort with ultracode on, but `applyFlagSettings()` declares `effortLevel` without that value. Pass both keys for the same result:

```typescript
const q = query({ prompt: messageStream });
await q.applyFlagSettings({ ultracode: true, effortLevel: "xhigh" });
```

Passing the `ultracode` key alone turns ultracode on at the session's current effort level. Before Claude Code v2.1.284, the key alone also set the level to `xhigh`.

The `"ultracode"` value requires Claude Code v2.1.203 or later and is accepted only by `applyFlagSettings()`, not by the `effortLevel` key in a settings file. The method needs streaming input mode.